SEP-2640, the Model Context Protocol (MCP) Skills Extension created 2026-04-23, identifies skill content served over MCP as a prompt-injection surface. The reason is that skill content is instructional text delivered to a model. The extension therefore imposes security requirements on hosts. Among them, hosts must treat MCP-served skill content as untrusted model input and must tag it with the identity of the originating server when it enters model context.